# Troubleshooting: someone can't open a "Share & copy link" artifact in Claude

**Applies to:** legacy artifacts, meaning artifacts made in a chat that are shared with "Share & copy link," on Claude Team and Enterprise plans.

**Symptom:** You sent the link to a chat artifact, and the recipient can't open it.

Work through these three questions in order.

## 1. Does the recipient belong to your organization?

If they don't, the link won't work for them. A link made with "Share & copy link" is closed to everyone outside your organization.

Asking an owner to turn on External sharing doesn't fix this. External sharing is the organization setting that makes "Anyone with the link" available for artifacts that have that option. Outsiders stay locked out of a "Share & copy link" link whether that setting is on or off.

## 2. Which account are they signed in with?

Colleagues must be signed in with their Team or Enterprise account, because the link opens only for users in your organization who are using that account. A coworker who is signed out, or who is using a different Claude account, should sign in with the Team or Enterprise one and try the link again.

## 3. Was the artifact made in a project?

An artifact that came from a chat inside a project carries one more requirement: the viewer needs access to that project. This explains the case where a teammate is in your organization, is signed in correctly, and still can't open the artifact. Membership in the organization isn't enough on its own, and the teammate can open the link only once they also have access to the project.